**Q: We're about to start collecting test cases for our agent from both experts and old records. What should we settle first?**

Settle the schema, meaning the shared format for test cases. Anthropic's article "Don't let infrastructure slow down your agent build" advises agreeing on it with your experts when collecting data, because a schema improvised for the first five test cases often has to be redone later.

Once the format is agreed, give the team an approved channel to submit test cases in it. Also make sure that the tests built from historical data and the handwritten expert test cases conform to one coherent test set.